A venture associate tracks about seventy startups and worries that a few will drop out of her weekly summary without anyone noticing. The funding-digest skill in the partner-built S&P Global plugin, in the anthropics/financial-services repository, has a rule for lists that large. When the company universe (the set of companies being checked) reaches 50 or more, the skill tells Claude to process it in batches of 15–20. After each batch, Claude is to look for companies that returned empty results and run them through the fallback steps before starting the next batch. Those steps include retrying with the legal entity name or the `company_id`, and checking that the company exists in S&P Global's data. The skill's entity resolution rules, this one included, are meant to avoid silent data loss.